Trademark attorneys, paralegals, brand owners and researchers are the four groups for whom one Claude plugin says it was built. People in these roles can use it to have Claude search USPTO filings and research proceedings of the Trademark Trial and Appeal Board (TTAB). The plugin with that intended audience is GleanMark, which is listed in the Claude marketplace.